**Refusal fallback middleware: error handling by SDK, non-streaming**

The Claude SDKs' beta refusal fallback middleware reacts to an error from a non-streaming retry differently by language.

| SDKs | Reaction to a retry error | If the last entry fails |
| --- | --- | --- |
| Python, TypeScript, Java, Go, PHP | Raise it | Raise it |
| C# | Run the next entry | Raise that entry's error |
| Ruby | Run the next entry | Return the refusal |

After a 400 error, Go, PHP and C# may first resend a retry once without its credit token.